**After `client.messages.create()` resolves, where do I find the reply text and the token numbers? Total beginner with this TypeScript library.**

Both are on the response object. In the Anthropic TypeScript SDK, `content` is an array of blocks, each with a `type`, so you loop over it and read `text` from the blocks whose type is `"text"`. The `usage` property reports the exact `input_tokens` and `output_tokens` of that request, with no second call needed.

```typescript
const client = new Anthropic();

const message = await client.messages.create({
  max_tokens: 1024,
  messages: [{ role: "user", content: "Hello, Claude" }],
  model: "claude-opus-5-6"
});

for (const block of message.content) {
  if (block.type === "text") {
    console.log(block.text);
  }
}
console.log(message.usage);
// for example: { input_tokens: 25, output_tokens: 13 }
```